`params.add_message(...)` takes two kinds of argument in the Anthropic Rust SDK (beta): the reply returned by the Claude API, passed as it is, and a fresh `MessageParam::user(...)`. It is called on parameters that were already built, and the calls chain:

```rust
let params = params
    .add_message(reply)
    .add_message(MessageParam::user("Tell me more."));
let reply = client.messages().create(&params).await?;
```

The last line sends the extended conversation and gets Claude's next reply.